The IT director for a county's emergency dispatch operation has a long list of possible weak points and a small staff. He needs to know which ones threaten the service and which to repair first.

Anthropic addresses this kind of problem in its November 30, 2026 announcement of Claude Mythos 5.2 in AWS GovCloud (US). It says that government agencies must protect the services they provide from being disrupted by cyber attacks, and it names critical services that support benefit payments, emergency response and public health. According to Anthropic, Claude helps teams know where they are vulnerable and what to fix first.

To use Claude Mythos 5.2 there, his organization would need verification through Anthropic's Cyber Verification Program and would have to meet additional eligibility requirements. His staff would still verify findings and approve each fix.